A developer named Kwame listed his main site as trusted for his analytics connector in the Connectors Directory. Links to the main site open straight away from his MCP App, the panel he shows inside Claude, but links to the docs subdomain still prompt for confirmation.

The cause is how HTTPS origin entries in **Allowed link URIs** are matched. An entry such as `https://docs.example.com` covers any `https://` URL whose hostname is exactly `docs.example.com`. Letter case doesn't matter and the port isn't compared, but subdomains are never included implicitly. An entry for `https://example.com` therefore leaves `docs.example.com` uncovered. Kwame needs a separate line for each subdomain his `ui/open-link` requests point to:

```text
https://example.com
https://docs.example.com
```

After the updated listing is published, clicked links to either host skip the **Open external link** modal.